`subagents.predefined_agents` and `workflows.predefined_agents` are two separate lists in the Claude Managed Agents beta Agents API. The first names the saved agents that an agent can spawn as session threads. The second names the saved agents that a workflow run's plan, a program the agent writes, can use. Although the fields share a name, an agent placed in one list is not added to the other.